**Keeping developers from overriding Claude Code's telemetry protocol**

A developer can ordinarily give one telemetry signal its own export protocol in Claude Code, for instance by setting `OTEL_EXPORTER_OTLP_LOGS_PROTOCOL` to `http/json` for logs. An organization that doesn't want such developer overrides can have them stripped at startup. From v2.1.217, Claude Code drops all developer-set per-signal protocol variables when managed settings, which administrators apply to all users, define the generic `OTEL_EXPORTER_OTLP_PROTOCOL`. For terminal sessions whose collector is set in the Enterprise Admin Console this doesn't apply, because those sessions don't follow the protocol variables.